**Our firm advises a few clients with Irish and Canadian affairs. I'd assumed Revax only handles UK tax. Is that right?**

Not quite. UK tax is the core coverage of Revax, the AI tax research assistant for accountants and tax advisers, but it also supports other jurisdictions. Its Claude marketplace listing names Ireland, the US, Australia, Canada and New Zealand among them, so both of your cases are on the named list. The listing also says the Revax MCP gives cited answers across 30+ jurisdictions. The UK remains the core, and the other countries are described as additional jurisdictions that Revax supports.